The legacy Usage and Cost API is only partly available on Claude Models on Google Cloud (Anthropic managed): its usage endpoint is supported, and nothing else from it is. The Usage and Cost Analytics API (beta) is available as well. Send requests for either API to the base URL without the workspace. Among the three predefined IAM roles, `roles/claude.admin` alone permits usage and cost calls.